A developer who hard-codes `auth.claude.com` URLs or OAuth parameter names into an integration should expect that those values may change, and that the flow may behave differently later. The reason is the release status of Claude Platform OAuth: it is prerelease software, classed as a Beta Service. For the same reason, it might not be a fit for a production system.